**Q: Why does JetBrains test models on its own code? Public benchmarks exist.**

JetBrains wants to see whether a model lives up to its benchmark scores on real work. CTO Vladislav Tankov explained in Anthropic's August 13, 2026 interview that "some models are tuned to score well on public benchmarks but fall down on actual tasks," and that this is a lot easier to check with a private repository. The company therefore runs a big evaluation pipeline, with large eval sets (collections of test tasks) built on private repositories. Those include its monorepo, meaning a single repository that holds the code of many projects.